An engineer on an editor plugin team has finished two features in their Model Context Protocol (MCP) client: showing forms that servers request, and presenting links that servers want users to open. She now needs to tell servers that the client can do both.

Both features belong to elicitation, and under MCP proposal SEP-1036 (2025-07-22), a client that supports elicitation MUST declare the `elicitation` capability during initialization. A client declaring it MUST support at least one mode: `form`, for in-band structured data, or `url`, for out-of-band interactions at an external URL. Her client handles both, so it declares:

```json
{
  "capabilities": {
    "elicitation": {
      "form": {},
      "url": {}
    }
  }
}
```

SEP-1036 has Final status and is kept as a historical record, so she verifies the declaration against the current MCP specification before shipping.